**Last month I spent a while explaining exactly how I want my sales report set up. If I ask for it again, the report-builder skill shouldn't quiz me from scratch, right?**

Right, that is how it is meant to work. The report-builder skill in Anthropic's small-business plugin instructs Claude to read `saved_reports.md`, its file of report definitions the owner has already built, before asking any questions. The file puts that instruction in bold and gives its reason: re-interviewing someone about a report they defined last month is "the fastest way to make this skill feel broken." So the lookup comes first, and a definition you already saved is supposed to be found there instead of being collected from you a second time.